To collect sign-ups for a Salesforce event, Claude can build a registration form, add questions to it and create managed dropdowns. To reach an event's audience by email, it can browse templates, list segments/audiences, schedule a campaign and pull performance metrics. These abilities come from the form tools and the email and audience tools in Blackthorn Forge MCP, Blackthorn's MCP server.